`script-and-duration.md` is a reference file in the QuickDesign skill, part of the quickdesign plugin in the anthropics/claude-plugins-community GitHub repository. One of its rules covers scripts, meaning TTS-style narration text supplied by the user. When a script is present and the `--generate-audio` flag is on, Claude is told to put the script into the video prompt verbatim as quoted speech, with the camera, lighting and framing context kept around the quote. Stripping the text is acceptable for pure action prompts that have no spoken content, but the file says to check first.